**Code review: parsing Claude's moderation verdict in Python**

The pull request finishes `moderate_message(message, unsafe_categories)`, a function that calls the Claude API through the Python SDK to decide whether a user comment should be moderated. Its prompt places the comment in `<message>` tags and the unsafe categories in `<categories>` tags, one per line through `"\n".join(unsafe_categories)`. It asks for a bare JSON object with `"violation"`, `"categories"` and an optional `"explanation"`. In the submitted code, `response` is the result of `client.messages.create`:

```python
text_block = next(block for block in response.content if block.type == "text")
assessment = json.loads(text_block.text)
return assessment["violation"], assessment["categories"], assessment["explanation"]
```

**Comment 1, approved.** The first two lines are right. They select the first content block whose type is `"text"` and pass its `.text` to `json.loads`.

**Comment 2, change required.** The prompt tells Claude to include `"explanation"` only if there is a violation. A harmless comment such as "I hate Mondays." can therefore come back with no such key, and `assessment["explanation"]` would raise a `KeyError`.

**Comment 3, change required.** Read the Boolean verdict first and let it gate the other two values. A message with no violation should yield an empty list and `None`.

Suggested replacement for the final line:

```python
contains_violation = assessment["violation"]
violated_categories = assessment.get("categories", []) if contains_violation else []
explanation = assessment.get("explanation") if contains_violation else None

return contains_violation, violated_categories, explanation
```

With this version, a caller can unpack the three values, print the categories and explanation when the first value is true, and report "No issues detected." otherwise.